Matching a company's look without any prior setup takes one attachment: give Claude an existing deck or a brand file and ask it to follow that style when it builds your slides. That's the route in Claude Slides for people with nothing configured yet. The lasting alternative, which starts all later decks in your brand's fonts and colors, is a design system set up in Claude.